**Q: I'm new to this and inherited a computer use agent built for Claude Fable 5.1. We're upgrading it to Claude Fable 5.2, and we don't run on Bedrock. Which tool name am I supposed to declare now?**

Declare `computer_toolset_20260801`, the computer use toolset. For Claude Fable 5.2 on any platform other than Amazon Bedrock, it takes the place of the earlier `computer_20251124` tool.

Search the inherited code for `computer_20251124`. If that tool is still declared when you change the model ID to `claude-fable-5-2`, the request comes back as a 400 error. Make both changes together: the new model ID and the move to the toolset. The Amazon Bedrock exception for the older tool doesn't cover your deployment.